**Background code in Code Mode**

Background code is JavaScript that continues running while your conversation with Claude goes on. It's part of Code Mode, the experimental Claude Code feature in which Claude writes JavaScript to make its tool calls. Code in the background can run for up to two hours, and you can keep talking to Claude throughout. It depends on the permission mode that the session begins in: start the session in auto mode or in `bypassPermissions` mode.